# How to pin model versions for Claude Code on Amazon Bedrock

Do this before rolling Claude Code out to several users. Left unpinned, the `sonnet` and `opus` aliases follow Claude Code's built-in Bedrock default, which may be behind the latest release or not yet available in your account.

**1. Assign a Bedrock model ID to each alias.** The `ANTHROPIC_DEFAULT_*_MODEL` environment variables hold the pins. In Bash or Zsh:

```bash
export ANTHROPIC_DEFAULT_OPUS_MODEL='us.anthropic.claude-opus-4-8'
export ANTHROPIC_DEFAULT_SONNET_MODEL='us.anthropic.claude-sonnet-4-6'
export ANTHROPIC_DEFAULT_HAIKU_MODEL='us.anthropic.claude-haiku-4-5-20251001-v1:0'
```

The PowerShell equivalent is:

```powershell
$env:ANTHROPIC_DEFAULT_OPUS_MODEL = "us.anthropic.claude-opus-4-8"
$env:ANTHROPIC_DEFAULT_SONNET_MODEL = "us.anthropic.claude-sonnet-4-6"
$env:ANTHROPIC_DEFAULT_HAIKU_MODEL = "us.anthropic.claude-haiku-4-5-20251001-v1:0"
```

**2. Check the prefix.** The leading `us.` in each ID is a cross-region inference profile prefix. Change the IDs if your organization uses another region prefix or application inference profiles. AWS GovCloud regions take `us-gov.` in its place.

**3. Tidy the picker if you want to.** The `/model` picker is the list from which users choose a model inside Claude Code. Once the pins are in place, you have the option of hiding older versions from it.

**4. Start Haiku 5.5 by its Anthropic ID.** To use Haiku 5.5 on the Amazon Bedrock Invoke API, run Claude Code v2.1.293 or later and pass the Anthropic model ID on the command line:

```bash
claude --model claude-haiku-5-5
```

This value has no `us.anthropic.` portion, unlike the Bedrock IDs in step 1.